Where can a developer find a sample of Claude summarizing legal documents? Anyone planning to streamline regulatory work, litigation preparation, or the review of contracts can study an example implementation at https://platform.claude.com/cookbook/capabilities-summarization-guide. That page is the summarization recipe, which is part of the Claude Cookbook.